People who send Claude a single message in Chat and then leave display almost no critical evaluation. Those who keep the conversation going and refine the result over follow-up turns score better on all the other fluency dimensions that Anthropic measures. The additional turns create the space in which other skills develop. On this evidence, the AI Fluency Index identifies iterating as Chat's signature move, its term for the gateway behavior that raises the remaining indicators most reliably.